Subbly Ecommerce Toolkit is a plugin listed in the Claude marketplace. It connects an AI assistant to Subbly, the ecommerce platform. According to its listing, the plugin is used to manage seven kinds of things in a Subbly store: products, bundles, subscriptions, customers, orders, coupons and webhooks. It also serves a development purpose, which is building custom storefronts with the Subbly SDK and the Subbly cart widget.